`matters/_log.yaml` is the ledger of the `litigation-legal` plugin, the Litigation Counsel Plugin in the anthropics/claude-for-legal repository. It has one row per matter and lists every matter in the portfolio, closed ones included. The plugin's skills can parse the file, and it serves as the source of truth for rollups, the status summaries that cover the portfolio.

```
matters/
├── _log.yaml                  # ledger (all matters, including closed)
```